**Q: I heard Claude Opus 4.1 was shut off on June 5, 2026. Is that the right date for my postmortem?**

No, June 5, 2026 was the deprecation announcement, which is a different event from the shutdown. On that day Anthropic deprecated Claude Opus 4.1 (model ID `claude-opus-4-1-20250805`) and scheduled its retirement on the Claude API for August 5, 2026. Developers therefore had two months between the notice and the planned retirement date.

For the remediation part of your write-up, the migration target that Anthropic recommended in the announcement was Claude Opus 4.8. Note too that the August 5, 2026 date was given for the Claude API specifically.